The Azure Skills plugin, a Microsoft Azure MCP integration in the Claude plugin marketplace, is used from Claude Code. According to its marketplace listing, the plugin lets users do three things directly from Claude Code: manage their Azure infrastructure, monitor applications, and deploy resources. The listing addresses the user in these words: "Manage your Azure infrastructure, monitor applications, and deploy resources directly from Claude Code."